**Q: My understanding is that disabling the "Dangerously always allow" button in the Claude Office add-in drops people who were skipping permissions to "Accept all edits", not all the way to "Ask before edits". Correct?**

Correct, when that slug is listed without its companion. Putting `permission_mode.dangerously_always_allow` in the `disabled_features` manifest key removes the "Dangerously always allow" button from approval cards, so users can't switch to "Skip all permissions". Those already in that mode are moved to "Accept all edits". The outcome changes if `permission_mode.accept_all_edits` is listed too, in which case they are moved to "Ask before edits":

```bash
disabled_features='permission_mode.dangerously_always_allow,permission_mode.accept_all_edits'
```